A Claude Code user who isn't running screen reader mode may still want a signal at the moment Claude is waiting for them. Claude Code can ring a terminal bell in that situation. To get the bell, set `preferredNotifChannel` to `"terminal_bell"` in Claude Code settings:

```json
{
  "preferredNotifChannel": "terminal_bell"
}
```